The breakout room guide in the Zoom plugin, a partner-built Claude plugin in anthropics/knowledge-work-plugins, opens with how Zoom identifies rooms. It states that when a meeting uses breakout rooms, each room gets its own meeting UUID. The guide draws two consequences for a Zoom App. Handling transitions between rooms is something the app needs to do, while syncing state between rooms is optional.